**Handing last quarter's workbook to the Excel Skill**

*We already have a finance workbook and want Claude's `xlsx` Skill to add a summary tab. How does the workbook reach the Skill in the first place?*

It takes two steps. First, upload the workbook with the Files API. Second, reference the uploaded file in your Claude Messages API request by means of a container upload block, which is the block type used to supply input files for Agent Skills to work on.

The rest of the request stays the same as any Skills call: list the `xlsx` Skill in the `container` parameter and include the code execution tool in `tools`. The Files API therefore serves both directions. It carries your input in, and it is also how you download whatever the Skill creates, using the `file_id` values in the response.